**If we turn on Enterprise Frontier Safeguards on Google Cloud, where do the prompts and responses actually end up?**

They go into storage that belongs to you. With Enterprise Frontier Safeguards (EFS) on Google Cloud's Agent Platform, Cloud Storage buckets inside your own Google Cloud project hold copies of the prompts and responses that EFS covers, and those copies are encrypted. Note the qualifier: this applies to covered traffic, meaning the endpoints and models named in the setup guide that Anthropic provides. EFS is in beta. For the list of supported models and the enrollment steps, check Google's EFS documentation.